**Question and passages together in one user turn**

*My app runs the vector search first, then sends the hits along with the user's question. No tool loop. Surely either Claude API handles that?*

Only the Messages API does. There, `search_result` blocks can sit directly in a user message next to a `text` block holding the question. Managed Agents doesn't accept them in `user.message` events and takes them only in tool results. For your flow, use the Messages API with user message content like this:

```json
[
  {
    "type": "search_result",
    "source": "https://docs.company.com/guide",
    "title": "User Guide",
    "content": [{ "type": "text", "text": "Important documentation..." }],
    "citations": { "enabled": true }
  },
  { "type": "text", "text": "What does the guide say about setup?" }
]
```

Citations are disabled by default, so set `enabled` to `true`, and use the same setting on every search result in the request. Mixed settings cause an error.